Before recommending a Claude add-on to his client, a freelance security consultant wants to know whether it reaches every part of the client's security platform. The client uses separate tools for reaching internal apps, browsing the internet, measuring how well apps perform for staff, the software on each laptop, exposure to the outside world, and reporting.

Those tools are all Zscaler products, and the Zscaler plugin for Claude covers six of them:

- ZPA, for private access
- ZIA, for internet access
- ZDX, for digital experience
- ZCC, the client connector
- EASM, for attack surface
- Z-Insights, for analytics

Each item on the client's list matches one of the six. According to its Claude marketplace listing, the plugin creates and manages policies, troubleshoots connectivity, audits security configurations, and investigates incidents across this ecosystem.